Hana handles IT operations for a publishing house. She is building a report from Terraform data about the company's Claude Tag channels and needs the workspace identifier that can show up beside the guest rules, the instructions and the model. She expected something like `T0123ABCD` and wants to confirm the format before she writes a check.

Her check should look for `slws_`. The Anthropic Terraform provider, a public beta, has a resource named `anthropic_beta_claude_tag_slack_channel` for a Slack channel set up for Claude Tag. Under `sources.guest_policy`, `sources.instructions` and `sources.model`, a `slack_workspace` block contains the string `slack_workspace_id`. It is the workspace's identifier, it starts with `slws_`, and it is read-only.

An example path is `sources.model.slack_workspace.slack_workspace_id`. The `T` format belongs to a different attribute, `workspace_id`, which is Slack's own identifier for a workspace.